**Q: I'm building my first agent that clicks through apps with Claude, and I only have time for one improvement this week. What should it be?**

Downscale your screenshots before you send them to the API. Anthropic's May 13, 2026 guide, "Best practices for computer and browser use with Claude", names this pre-downscaling as the single highest-impact optimization, and also one of the simplest. The advice covers the Claude 4.6 family (Opus 4.6, Sonnet 4.6, Haiku 4.5) and Opus 4.7. It targets click accuracy, which Anthropic calls the foundation of any computer use integration. When clicks don't land where they should, nothing downstream works: forms don't get filled, buttons don't get pressed, and workflows fail.